"Poke it and see if it wakes up" is the habit at a comic-book shop: when the inventory-describing agent freezes at its spending ceiling, a script fires a stop signal. Nothing shows in the log, and later some jobs never restart.

In Claude Managed Agents (beta), a `user.interrupt` sent while all threads are paused at the session budget is accepted, does not appear in the event list, and stops no thread, since each one is already paused. It does not continue the session. It can also have a side effect: if the session has open workflow runs, the interrupt can pause them, and runs paused that way do not resume when the budget is changed or removed. The script should drop the interrupt and update the budget instead. For runs already paused by an interrupt, update the budget first, then send a `user.message` asking the agent to continue its runs.